Claude Fable 5 and Claude Fable 5.1 share a default effort of `high` in the Messages API, and both should start there. Effort decides how many tokens a response spends. Routine work steps down to `medium` or `low`. On Claude Fable 5.1 that step also covers latency-sensitive work and waits until evals show quality holds. The upward path differs: Claude Fable 5 uses `xhigh` for its most capability-sensitive workloads, while Claude Fable 5.1, which supports all five levels, uses `xhigh` or `max`.